**Which value should `CMA_INFERENCE__ATTRIBUTION` have on newer releases of self-hosted Claude Managed Agents? I'm carrying our old 0.15.0 settings forward.**

None: remove it. On releases after 0.15.0, the server doesn't start if either `CMA_INFERENCE__ATTRIBUTION` or `inference.attribution` is present, so the fix is to delete the setting rather than change its value. Check your copied settings for both spellings before you start the new release.

On those later releases, every model call that the server makes to the Claude API includes the session ID, the agent ID, and the environment ID. The deletion applies to upgrades from 0.15.0 or any earlier release.